**We're on Claude Enterprise with group configurations. Is it enough to put the marketplace lists in the catch-all?**

No. When an Enterprise organization uses group configurations, the lists belong in every group configuration and in the catch-all as well. That applies to both keys: `strictKnownMarketplaces`, the allowlist of Git repositories that may be added as plugin marketplaces, and `blockedMarketplaces`, the blocklist.

An Owner sets these keys under **Managed settings** at **Organization settings > Claude Code**, with entries such as this one for a GitHub repository:

```json
{ "source": "github", "repo": "your-org/approved-plugins" }
```

So if you have three group configurations, add the lists in four places: each of the three groups plus the catch-all. Claude Code enforces the lists too, including against Anthropic's official marketplace.